Suppose a platform serves two companies through one Claude API organization, and the first company's requests lead Anthropic to take a safety enforcement action such as a ban or a restriction. The action can be confined to the first company, and in that case the second company's requests continue unaffected. What makes this possible is a user profile for each company, created by the platform, with the profile's ID sent on that company's requests.